Reviewing a log the next morning is how a greenhouse supplier's developer currently finds actions Claude took that the team would have stopped. What the developer wants is a chance to say no beforehand. **Validate tool calls** in Inference hooks, a Claude Enterprise feature, provides it.

With the switch on, the tool calls in each of Claude's responses go to the organization's AI security server, and they wait for its allow or deny verdict before they run. A new configuration already has it on. It does nothing while **Enforce verdicts** is off, and it works only while **Check prompts and tool calls** is on.

The developer adds rules for tool calls to the server, confirms that both of those controls are on, and allows about a minute for any change to reach every Anthropic server.